**Could something in my settings be hiding `/ship`? I've updated and restarted Claude Code twice and it's still gone.**

Yes, two settings can make the pull request command `/ship` unavailable: `disableBundledSkills`, and a `ship-local` entry under `skillOverrides`. To learn which settings your session loaded, run `/status` at the Claude Code prompt and read the `Setting sources` line; this check applies outside the Desktop app. Go through every settings file that you own and delete `disableBundledSkills` along with any `ship-local` entry under `skillOverrides`. Managed settings are the exception, since changing those means asking your administrator.